**Worked Example: A Help Desk Shift with the Zscaler Plugin for Claude**

An administrator using the Zscaler plugin from the Claude marketplace receives several requests in one shift. Four Zscaler products are involved: ZPA (private access), ZIA (internet access), ZDX (digital experience), and ZCC (the Zscaler Client Connector).

**Request 1: a user cannot connect, and the cause is unknown.** The skill `cross-product-troubleshoot-user-connectivity` fits, because it troubleshoots across ZPA, ZIA, ZDX, and ZCC. Its end-to-end investigation opens with ZCC client status and enrollment, then moves to ZDX digital experience scores and metrics.

**Request 2: a team says one website will not open.** The administrator runs `/check-access`, which determines whether a user or group can access a specific URL via ZIA policies.

**Request 3: several people call an application slow.** The `zdx-analyze-application-health` skill uses ZDX scores, metrics, and affected-user breakdowns to analyze one or more monitored applications across the organization and to identify the degraded ones. The `/app-health` command covers the same topic with ZDX scores and metrics. To see whether a particular office fares worse, the administrator turns to `zdx-compare-location-experience`, which compares locations, departments, and geolocations and shows which offices or regions have the best and worst experience for specific applications. The `/compare-locations` command makes that kind of comparison too.

**Request 4: a ZCC user needs a logout password.** The skill `zcc-generate-logout-otp` generates a One-Time Logout Password (OTP). It takes the admin from a user identifier, either an email or a device name, through device lookup, confirmation, and retrieval of the OTP.